**`context_management` with the `compact_20260112` edit**

`context_management` is the Claude API request parameter that carries the `compact_20260112` edit, which requests server-side compaction at a token threshold. Anthropic's servers handle that compaction, and it works together with the tool runner in the Python, C#, Go, Java and PHP SDKs. For these SDKs (Python in v1.0 and later), it stands in for the beta client-side `compaction_control` option, which their runners do not support.